Placing a HubSpot deal or ticket in a pipeline stage means writing a value into `dealstage` on a deal or `hs_pipeline_stage` on a ticket, and that value must be the stage's `id` rather than its `label`. Both fields are found on the stage object from HubSpot's Pipelines API, alongside `displayOrder` and `metadata`. As the `hubspot` plugin in Anthropic's `claude-tag-plugins` repository documents, ticket stages carry `{ticketState}` (`OPEN` or `CLOSED`) as metadata, while deal stages carry `{probability}`.